**Code review: an outcome event for a Managed Agents session (Python)**

The change under review sends an outcome, a description of the desired result plus a scoring rubric, to a session in Claude Managed Agents (beta). `agent` and `environment` already exist. Submitted code:

```python
client.beta.sessions.events.send(
    session_id=session.id,
    events=[
        {
            "type": "user.define_outcome",
            "description": "Build a DCF model for Costco in .xlsx",
            "max_iterations": 50,
        }
    ],
)
```

**Missing rubric.** The event has no `rubric`, and an outcome requires one. Since the team plans to run this job in many sessions, upload the markdown through the Files API once and pass its ID.

**Iteration limit.** Fifty is above the maximum of 20 for `max_iterations`. Pick a value up to 20, or drop the optional field to get the default of 3.

**Planned follow-up message.** The pull request notes propose sending a user message afterward to start the agent. That is unnecessary, because work begins as soon as `user.define_outcome` arrives.

Revised version:

```python
from pathlib import Path
from anthropic import Anthropic

client = Anthropic()
rubric = client.files.upload(file=Path("/tmp/rubric.md"))

session = client.beta.sessions.create(
    agent=agent.id,
    environment_id=environment.id,
    title="Financial analysis on Costco",
)
client.beta.sessions.events.send(
    session_id=session.id,
    events=[
        {
            "type": "user.define_outcome",
            "description": "Build a DCF model for Costco in .xlsx",
            "rubric": {"type": "file", "file_id": rubric.id},
            "max_iterations": 5,
        }
    ],
)
```

**Optional simplification.** Passing that single event in `initial_events` on the create request would merge the last two calls. Ports to other SDKs should use `initialEvents` (Java, PHP) or `InitialEvents` (C#, Go).